A lookup table from request identifier to answer text is a handy final form for output from the Claude Message Batches API. Only successful results go in, since a result's type can also be `"errored"`, `"canceled"` or `"expired"`. In Python, the keys come from `result.custom_id` and the values from the text in `result.result.message`. The loop that fills the dict runs over `client.messages.batches.results(batch.id)`.

```python
answers = {}
for result in client.messages.batches.results(batch.id):
    if result.result.type != "succeeded":
        continue
    msg = result.result.message
    answers[result.custom_id] = next((b.text for b in msg.content if b.type == "text"), "")
```